**Adjusting to a particular authorization server's token rules**

Arjun tests MCP servers against three authorization servers. One rejects clients that ask for refresh tokens at registration, another wants scopes repeated on refresh, and on the third he wants to clear local sign-in state without cancelling the grant.

Each need maps to a field in a server's MCP Inspector catalog entry:

| Field | Default | Controls |
| - | - | - |
| `oauth.requestRefreshToken` | `true` | Whether the client declares the `refresh_token` grant when it registers |
| `oauth.scopeOnRefresh` | `false` | Whether a refresh-token request carries `scope` |
| `oauth.revokeOnClear` | `true` | Whether clearing the server's OAuth state also revokes the grant at the authorization server (RFC 7009) |

Arjun sets the first to `false`, the second to `true` and the third to `false`, each on the relevant entry. The Inspector writes these fields only when they differ from their defaults.